**Q: Self-hosted runner: does it wipe session directories when a session finishes?**

Only if you ask it to. Claude Code 2.1.268, released September 10, 2026, added the `--remove-session-state` flag to `claude self-hosted-runner`, and the flag is off by default. Turn it on like this:

```
claude self-hosted-runner --remove-session-state
```

With the flag set, the runner deletes each session's per-session directories under `<base-dir>/_sessions/` when that session ends. Without it, this deletion does not happen, so a runner started with default options doesn't perform this cleanup. Leave the flag off if you want those directories to remain after sessions end.